Web search and connectors keep working in Cowork (local mode) even after an Owner cuts down the network access of Cowork's virtual machine, since their traffic never passes through that machine. What the restriction does reach, besides Cowork's shell commands in Claude Desktop, is code execution in chat. The control with this scope is **Allow network egress** in **Organization settings > Capabilities**; web search has its own **Web search** toggle under **Data sources**.